An engineering manager plans to hand design files to an outside machine shop. The NDA on his desk covers information flowing in one direction only, and he fears the review will reject it on sight.

The nda-review skill in Anthropic's commercial-legal plugin (anthropics/claude-for-legal) is written to avoid that reflex. A unilateral NDA is one where one party discloses and the other only receives. For such agreements Claude is told not to flag RED, the stop-and-talk-to-legal bucket, or exit immediately, because "A one-way NDA is appropriate in some situations."

The skill's mutuality check applies the team's playbook position from `~/.claude/plugins/config/claude-for-legal/commercial-legal/CLAUDE.md`. If the playbook doesn't address one-way NDAs for this context, Claude is instructed to run a short one-way questionnaire about the relationship and surface the result for a human.